Students using a homework helper on the Claude API complain that the answer is slow to begin, yet the teacher dashboard also tracks how long the full reply takes. The developer worries that fixing one wait will quietly stretch the other.

In a measured latency search, where many changes are weighed on an eval under rules written in advance, the first rule handles this. It names the wait being optimized and the percentile it is read at. It also records any limit on a second wait the user watches, here the full reply, and that limit is held to the same test as the quality bar.

If the school has set a latency target, the rule spells out what "meets the target" means. One example definition is that the point estimate is under the target in every pass, a pass being one interleaved run of configurations over the same tasks.